**Claude Code says "Disk quota used up:" but my volume has plenty of free space. Isn't the message just wrong?**

Free space on the volume doesn't rule it out, because your quota can be exhausted while the volume still has room. The wording tells you what to delete on the volume that holds Claude Code's temporary directory:

- For `Disk quota used up:`, `disk quota is used up (EDQUOT)`, or `Disk full: a test write`, remove files that belong to you, even if free space is still reported.
- For `Disk full: this computer's volume` or `disk is full (ENOSPC)`, remove unneeded files from anywhere on that volume.

After clearing space, ask Claude to run the command again.